**A leftover line in a shell profile**

Rafael, a backend developer at an energy company on Claude for Enterprise, finds that his teammates' Claude Code picks up the organization's rules and his doesn't. Months ago he pointed Claude Code at a test endpoint and forgot about it.

The missing rules are server-managed settings, which Claude Code normally fetches from `api.anthropic.com`. It skips that fetch for a user's sessions when their shell exports a `CLAUDE_CODE_USE_*` provider variable or a non-default `ANTHROPIC_BASE_URL`. Rafael's old `ANTHROPIC_BASE_URL` export qualifies.

He can confirm this from the terminal:

```bash
claude doctor
```

Running `/status` in a session works as well. Both report the skipped fetch and its cause. Removing the export from his shell restores delivery.